**Diagnosing a machine that has no sensors**

Most machines are not instrumented, so a breakdown diagnosis very often has to begin with no sensor readings at all. Four kinds of evidence remain: the history, the notes, the photos and the manual. Claude is told to work from those and to state plainly that sensor evidence was unavailable, whether the asset has no sensor data or the historian export that would deliver it is missing. This guidance, including the remark about instrumentation, comes from breakdown-to-next-report, a skill in the Claude for Manufacturing plugin.